By default, Anthropic does not train its models on the inputs or outputs of Team and Enterprise customers, while people on the Free, Pro, Max and Ultra plans can check their own configuration under Settings > Privacy. These account-wide data policies also govern chats and files from Claude Science, Anthropic's beta research product, because it operates inside Claude.